The web search tool is the companion that web fetch needs in the Claude API when a user identifies a resource by name and supplies no URL. A particular article, a README, a pricing page or a documentation section can all be requested this way. With both tools enabled, a supported model such as `claude-opus-5-6` first locates the resource through search and then retrieves it with `web_fetch`. URLs from web search results are among those that web fetch is permitted to open, whereas URLs appearing only in Claude's own output are not.